# A pairing session: cleaning up overlap in Anthropic SDK tracing

Two engineers review OpenTelemetry traces from a Python service that calls Claude with the Anthropic SDK.

**Mira:** Every request is listed twice. Are we calling the API twice?

**Tom:** Probably not. The span from the SDK and the span from the Claude API have the same name. Compare the span kind or `service.name`. A duplicate also happens when another library traces the SDK, and then we turn off one of the two. `Anthropic(open_telemetry=False)` turns spans off for one client.

**Mira:** Our HTTP client instrumentation already sends trace headers. Does that call for the same switch?

**Tom:** No, a narrower one. Turning off propagation stops the SDK's trace context and baggage headers, while its spans keep coming. Every SDK but C# offers it.

```python
client = Anthropic(open_telemetry={"propagation": False})
```

Passing `open_telemetry` overrides all `ANTHROPIC_OPEN_TELEMETRY*` environment variables, so keys we omit use their defaults.

**Mira:** Our other service keeps propagation on. How does it label API spans by user?

**Tom:** Through baggage, the key-value pairs in the W3C `baggage` header. With the W3C baggage propagator registered, a `user.id` entry becomes `user.id` on the request's API spans:

```python
from opentelemetry import baggage, context

client = Anthropic()

token = context.attach(baggage.set_baggage("user.id", "4f2a"))
try:
    message = client.messages.create(
        model="claude-opus-5-6",
        max_tokens=1024,
        messages=[{"role": "user", "content": "Hello, Claude"}],
    )
finally:
    context.detach(token)
```

**Mira:** Could the value be a login email?

**Tom:** It has to be opaque. The API discards a `user.id` containing an email address. It also never sets one for organizations that have a HIPAA or FERPA data-handling restriction with Anthropic.